**Reading a message batch's results in TypeScript**

The results of a message batch have their own address: the batch URL with `/results` appended, read with GET. Retrieving the batch without that suffix gives a `MessageBatch`, whereas the results request is typed `MessageBatchIndividualResponse`. A program built on Anthropic's TypeScript SDK makes the results request by handing the batch ID to `client.messages.batches.results`.

```ts
// GET /v1/messages/batches/{message_batch_id}/results
client.messages.batches.results(messageBatchID, { ...params })
```